# How to Follow an MCP Feature Removal as an SDK Maintainer

SEP-2596 (created 2026-04-17) defines how a Model Context Protocol (MCP) feature moves from Active to Deprecated to Removed. These steps help a maintainer of an MCP SDK, in any language, tell what has happened to a feature and what the policy asks of the SDK.

1. **Do the required work at deprecation time.** SDKs implement deprecation as part of the SDK Tiering System defined in SEP-1730. Once the revision that deprecates a feature is released as Current, a Tier 1 SDK MUST mark the matching API surface deprecated in its next release with the language's native mechanism, such as `[Obsolete]` in .NET.

2. **Read the earliest removal as eligibility.** Passing the minimum deprecation window does not remove a feature, and one can remain Deprecated long afterward. Look for evidence of an actual removal instead of inferring it from a date.

3. **Check the deprecated registry.** This page lists features in the Deprecated state. A removed feature's row has moved to the page's Removed section, where it links to a changelog entry.

4. **Follow the link.** The revision's `changelog.mdx` lists the feature under "Removed", and the entry points to the deprecation SEP and to the last Final revision that contained the feature.

5. **Compare the draft.** The feature is gone from the draft specification prose and, if it had an entry there, from `schema/draft/schema.ts`.

6. **Expect no new obligations.** The removal step places no additional requirements on SDK maintainers under the policy; the SDK duties it defines attach to deprecation.